Claude Code 2.1.239, a release of Anthropic's agentic coding tool for the terminal, changed how the tool calculates its cost estimates. For data-residency workspaces, the estimates now include the 1.1× premium charged for US-only inference. The change applies to all three places that the changelog lists as cost estimates: the `/cost` command, the status line, and the `--max-budget-usd` flag.